**Keeping Claude Code from pushing a tracking branch to `main`**

A working branch that tracks `main` could end up pushed to `main` unintentionally when git is configured with `push.default` set to `upstream`. To prevent that, the January 6, 2027 release of Claude Code (version 2.1.361) made Claude run its pushes with `push.default=simple` for users who have the `upstream` value. Updating `main` remained possible, but the request to Claude has to name `main` explicitly.